**How far a workspace's 30-day retention reaches**

30-day retention, once enabled on a workspace in a legacy zero data retention (Legacy ZDR) organization, covers all of that workspace's requests, whichever model they go to. It isn't limited to Covered Models such as Claude Opus 5.6, the models that require it. The default workspace adds a further reach: some apps let people sign in with a Claude Console account without choosing a workspace, their requests fall back to the default workspace, and retention there covers them too.